**Q: I'm on a Team plan using Opus 4.6 in Claude Code. Don't I still need extra usage to get the 1M context window?**

That requirement was dropped. Claude Code 2.1.75, released March 13, 2026, made the 1M context window for Opus 4.6 available by default on the Max, Team, and Enterprise plans. Before that release, the larger window required extra usage, which is the rule you remember.

The change named those three plans and that one model, so don't read it as a statement about other plans or other models. To see whether your install is 2.1.75 or newer, check your version:

```
claude --version
```